**My understanding is that organizations with zero data retention can't use skills delivered by MCP servers during the beta. Correct?**

Correct. During the beta, Skills over MCP, the Claude feature that lets an MCP server bring its own skills, isn't available to some organizations, including those with HIPAA, zero data retention, or FERPA. A separate limit applies to skills from connectors, which also aren't available to some other organizations, including those with customer-managed keys. Anthropic's November 24, 2026 announcement introduces both lists with "including", so the named cases are examples of the excluded organizations.